**Can I trust the sessions-per-connector count?**

*I'd like to report how many Cowork sessions touch each connector. Many of ours run in the cloud. Is there a date after which the session count in the Claude Enterprise Analytics API becomes reliable?*

There is no such cutoff for this number. In connector usage, `distinct_session_connector_used_count` can leave out many Cowork cloud sessions on any date. Cloud sessions are the ones that run in Anthropic-managed environments instead of on the user's machine. The gap applies to the field in both `cowork_metrics` and `chat_cowork_unified_metrics.sessions`, the second of which belongs to Chat and Cowork unified, the product that brings Cowork's features into claude.ai chat.

With heavy cloud use, note in your report that the session count can be lower than actual use.